**The claude.ai tags page**

The tags page at `https://claude.ai/admin-settings/tags` is where an organization owner configures project tag keys. From it, the owner can:

* archive or restore a tag key
* archive or restore a value on a key's list
* switch a key between **Predefined values only** and **Any value**
* make a key required on newly created projects
* allow a key on chats and sessions, or require it on new ones

These tasks stay in claude.ai. The Claude Admin API's project tags beta also can't create tag keys or projects.